**Should I design for speed from day one when building on the Claude API?**

*My plan is to start with the fastest model and the shortest prompt I can write, then add detail only if quality is bad. Sound right?*

Anthropic recommends the opposite order. Begin by engineering a prompt that works well with no constraints on which Claude model you use or how the prompt is written. Once it performs well, try strategies that reduce latency, meaning the time the model needs to process the prompt and produce its output.

The reason is that cutting latency too early might keep you from discovering what top performance looks like for your task. Starting unconstrained gives you a quality reference to compare each later speed change against.